The kept value in `terraform_data.first_external_id` tells you which ids an Enterprise Frontier Safeguards (EFS) Terraform directory for a customer-held Amazon S3 bucket was first applied with. The resource creates nothing in AWS. If `organization_id` or `user_profile_id` later differs, the apply stops with nothing changed and prints the value: the organization id comes after the first colon, and a user profile ID, if present, after the second. Run again with those ids, leaving out `user_profile_id` when there is no second colon. Forcing new ids through `-replace=terraform_data.first_external_id` renames the roles, which ends Anthropic's access once "Test setup" has passed.